Every so often, Ren sees Claude Code run the same shell command twice, once appending a duplicate row to a migration log. It happens only at the office, where requests pass through a company gateway, and only after a response breaks off partway.

When a streaming request fails mid-stream, Claude Code falls back to a non-streaming request. A proxy or gateway can cause that fallback to produce duplicate tool execution, which matches what Ren observes. Setting the environment variable `CLAUDE_CODE_DISABLE_NONSTREAMING_FALLBACK` to `1` disables the non-streaming fallback:

```bash
export CLAUDE_CODE_DISABLE_NONSTREAMING_FALLBACK=1
claude
```

A variable exported in the shell lasts for that terminal session. To have it apply every time `claude` runs, Ren can add it under the `env` key in `~/.claude/settings.json`.